**When an OAuth app gains or loses a client secret**

An OAuth app can authenticate with a client secret once the secret has been created for it, and it loses that ability when the secret is revoked. The Claude Compliance API reports the two events separately in the results of `GET /v1/compliance/activities`. Withdrawal of a secret is logged as `platform_oauth_app_client_secret_revoked`, and issuance of a new one is logged as `platform_oauth_app_client_secret_created`.